**Claude Tag in Slack: "Session failed to start"**

The message "Session failed to start: the session container never connected — please try again" comes from Claude Tag, the Claude app that responds to `@Claude` mentions in Slack. It means the session for your request didn't start at all. Failures of this kind are usually temporary. To retry, mention Claude in the same thread where the message appeared. If the session fails to start a second time, ask an admin for help.